Meeting intelligence, the work of drawing summaries and actionable insights out of meetings, is the specialty of one European company among the customers featured in Claude case studies. The business is small, operates in the software industry and uses the Claude Platform product. Its name is tl;dv, and its case study describes how integrating Claude took it from a meeting recap tool to an AI-powered analytics engine.